# How to deploy the claude-quickstarts Cloudflare Containers demo

This demo in anthropics/claude-quickstarts starts one Cloudflare container per managed-agent session when a webhook arrives.

**1. Check the requirements.** You need Node 20+, a Cloudflare account with Containers enabled, the `ant` CLI 2.0 or later, `jq`, and either `ant auth login` run once or `ANTHROPIC_API_KEY` exported in your shell.

**2. Create the agent and environment.** From `managed-agents/self-hosted-sandboxes/webhook-demo/`:

```sh
ant apply .
jq -r '.resources["./environments/webhook-demo.yaml"].id' claude-lock.json
```

`ant apply` reads `agents/webhook-demo.md` and `environments/webhook-demo.yaml`, shows the plan, creates both once you approve, and records their IDs in `claude-lock.json`. The second line prints the `env_...` ID. Five webhook-started providers share this directory, so run it once whichever you deploy. Then mint a key for the environment in the Console (Environments -> the environment -> Keys).

**3. Deploy the Worker.** In `cloudflare-containers`, put the `env_...` ID into `wrangler.toml` as `ANTHROPIC_ENVIRONMENT_ID`, and run:

```sh
npm install
npx wrangler secret put ANTHROPIC_ENVIRONMENT_KEY
npx wrangler secret put ANTHROPIC_WEBHOOK_SECRET    # any placeholder for now
npx wrangler deploy
```

**4. Register the webhook.** Add the printed URL in the Console (Manage -> Webhooks) for `session.status_run_started`, in the same workspace as the environment. Copy the `whsec_...` secret it issues and run `npx wrangler secret put ANTHROPIC_WEBHOOK_SECRET` again with the real value.

**5. Decide on the key switch.** The Worker passes the environment key into every container, where the agent can read it, so the demo fails closed. Until `ALLOW_ENVIRONMENT_KEY_IN_SANDBOX = "true"` is set in `wrangler.toml`, the Worker force-stops and refuses every work item. Set it only when every session in the environment trusts every other. With it on, each container start logs a warning.